For a view of changes that keeps pace with Claude's work, Claude Code (v2.1.287 or later, in fullscreen rendering) offers a display that reloads after each file edit and each shell command Claude runs. At the top are the modified files with counts of lines added and removed, and below them are the diffs themselves. Clicking `✕` in the header dismisses it, and so does a second `/diff`. This display is the diff panel.